Every morning a former farm manager messages her crop-logging app's users one by one, offering discounts and reminders so they keep coming back. Retention looks decent, and she wonders whether it belongs to the product or to her.

The effort test in Anthropic's Founder's Playbook addresses that question. Before product-market fit, the guide says, retention requires constant intervention: frequent outreach, incentives, personal follow-up, and heroic founder energy spent keeping users engaged. After product-market fit, the product starts doing that work on its own. The Playbook calls this shift in effort, when things begin pulling instead of pushing, one of the clearest signals that something real has changed. To apply it, she looks at how much of her retention depends on the daily messages. If it still needs them, it matches the guide's description of the period before fit.